### Finding the expensive step inside one agent run

*One Claude Managed Agents session burned far more tokens than its siblings. How do I find which call to the model was responsible?*

Go through the session's `span.model_request_end` events and compare their `model_usage` fields. That field exists for per-request cost tracking and efficiency analysis, and it looks like this:

```json
"model_usage": {
  "cache_creation_input_tokens": 0,
  "cache_read_input_tokens": 6656,
  "input_tokens": 3571,
  "output_tokens": 727
}
```

In this example the request created no cache entries, read 6656 tokens from cache, and reports 3571 input tokens and 727 output tokens. Listing those four numbers for each request shows where usage jumped. You can get the events by streaming `GET /v1/sessions/{id}/events/stream` or by polling `GET /v1/sessions/{id}/events`.